**Q: I dropped a new file into the `anthropic` gem's `lib/` tree. It gets autoloaded, right?**

No, the Anthropic Ruby SDK has no autoload. `lib/anthropic.rb` is one explicit list of `require_relative` lines, and users `require "anthropic"` themselves, so your file must be added to that list in dependency order. If the new code uses a standard library the gem didn't use before, add that library to `manifest.yaml` too. One more step can follow: the Steepfile, which configures the Steep type checker, loads each `manifest.yaml` entry as an RBS library. A stdlib without RBS signatures must therefore also go in the Steepfile's exclusion list, or `steep check` fails.